A polyglot team builds Model Context Protocol (MCP) servers with more than one of the official client and server libraries. Their tech lead believes two of the libraries handle the same case differently, and he wants to know who is responsible for keeping them in step.

That is the job of the MCP SDK working group. It keeps the official SDKs consistent, conformant, and current with the specification, which covers both his concerns: agreement between SDKs and agreement with the specification itself. Felix Weinberger leads the group. The Discord channel is `#general-sdk-dev`, a name without the "-wg" suffix that many MCP working group channels carry. The SDK working group is one of the active chartered MCP working groups.